During code review of a Java service that calls the Claude API, a model name written as a string literal deserves a second look. A literal gives the developer no auto-complete, and it gives no deprecation warning. If the Anthropic Java SDK already has a constant for that model, such as `Model.CLAUDE_OPUS_5`, switch to it. Keep `Model.of(...)`, or the `String` overload that builder methods often (not always) provide, for undocumented or not yet supported values.